**Q: We're about to swap the built-in roles on our self-hosted Claude Managed Agents server for our own authorization service. I assume our scheduled agent runs carry over unchanged?**

They don't. Once your own authorization service replaces the built-in roles, scheduled deployments (the feature that runs an agent at set times) aren't available on the self-hosted server. The ones you already have stop running, and no alert tells you that they stopped.

Plan the replacement before you switch. Have a scheduler such as cron start each session at the times that your scheduled deployments used to cover. The recurring work then depends on that external scheduler, since the server's own scheduling can't be used alongside a custom authorization service.